**Q: The error text my Claude Code hook logged has a chunk missing from the middle, plus a timeout line my command never printed. Is my script mangling it?**

Your script is probably fine, since Claude Code does both things itself. In `PostToolUseFailure` hook input, long `error` strings are truncated in the middle, and a marker of the form `... [N characters truncated] ...` stands where the removed text was.

Claude Code can also insert lines of its own into the string, such as `Command timed out after 2m 0s`. The `error` value is therefore not always a complete, verbatim copy of what the tool printed. Treat it as display text, and base your hook's logic on `tool_name`, `is_interrupt`, and the `Exit code N` first line.